A developer writing a terminal assistant for database migrations prints every event from a Claude Managed Agents session. Users see whole Python objects scroll past, when all they want is what the agent said.

The agent's words arrive in events whose `type` is `agent.message`. Such an event carries `content`, a series of blocks, and each block has its own `type`. The readable text is in `block.text` on the blocks where `block.type == "text"`. With the Anthropic Python SDK, the assistant filters first on the event and then on the block:

```python
with client.beta.sessions.events.stream(session_id=session.id) as stream:
    for event in stream:
        if event.type == "agent.message":
            for block in event.content:
                if block.type == "text":
                    print(block.text, end="", flush=True)
```

The arguments `end=""` and `flush=True` print each piece of text at once, with no added newline.